# Code review: eval runner for an SVG chart generator

This review covers a runner built with the claude-api skill's build-eval workflow for a Claude app that draws charts as SVG.

**Blocking: the runner bypasses the app.** It copies the app's system prompt and model string and makes its own Claude API call. Retry logic, tool wiring and context assembly all sit between the input and Claude, and none of them run in this version. Please invoke the application itself.

**Blocking: the pilot row is incomplete.** The trial run on a few inputs printed a score, but `usage` is absent from the row in `results.jsonl`. Reporting needs `model`, `usage`, the trace file and the guardrail fields we selected, all with non-trivial values. Whatever is missing or zero now will be the same on every case in the full run, and we usually could not reconstruct it afterward. Repair the runner until a single row is complete, then continue.

**Change requested: one artifact, several copies.** The trace (the per-case transcript) currently records this turn:

```json
{"role":"assistant","content":"...","attachments":[{"kind":"image","ref":"baseline/out/case_7_shot.png"}]}
```

The attachment is a screenshot, while the real SVG lives only in a fenced `svg` block inside `content`. The skill's full report viewer normally adds a "Render" toggle to fenced `html`, `svg` and `json` blocks in assistant turns, but it suppresses the toggle once a turn has attachments. The screenshot therefore disables inline rendering of the actual chart.

Write the SVG under the variant directory, `baseline` here, and attach it once to the turn that produced it:

```json
{"role":"assistant","content":"...","attachments":[{"kind":"svg","ref":"baseline/out/case_7.svg"}]}
```

Delete the screenshot step. With the file in `Turn.attachments`, the viewer has one source to render.